Choosing where to request live previews in Claude Managed Agents comes down to whose text should appear during generation. For the primary thread, the session-level endpoint is the right one: `GET /v1/sessions/{id}/events/stream`. For one specific thread in the session, the client connects to that thread's endpoint, `GET /v1/sessions/{sid}/threads/{tid}/stream`. The session-level endpoint never previews threads other than the primary one. Both enable previews through the same query parameter, `event_deltas[]`.